A graduate student writing about technology policy wonders why an AI company would hand its most capable model to only a few organizations instead of releasing it to everyone at once.

Project Glasswing is Anthropic's example of that choice. In its announcement of August 21, 2026, Anthropic said it had launched the project in April to put Claude Mythos Preview, which it called its most capable frontier model, and its successor, Claude Mythos 5, in the hands of a small group of organizations securing the world's most critical software.

The reason Anthropic gave was timing. Early access, it said, gave defenders a window to find and fix vulnerabilities before models with similar capabilities became generally available or reached malicious actors. For the student's paper, the point to record is that the small group was made up of defenders of critical software, who were given a head start.